**Fields of a batch in a List Message Batches response**

A `MessageBatch` in the `data` array of the Claude API's example List Message Batches response (`GET /v1/messages/batches`) has `type` set to `"message_batch"` and an `id` that begins with `msgbatch_`. It also has a `processing_status`, a `results_url` and five timestamps: `created_at`, `expires_at`, `ended_at`, `cancel_initiated_at` and `archived_at`. This excerpt shows those fields:

```json
{
  "id": "msgbatch_013Zva2CMHLNnXjNJJKqJ2EF",
  "archived_at": "2024-08-20T18:37:24.100435Z",
  "cancel_initiated_at": "2024-08-20T18:37:24.100435Z",
  "created_at": "2024-08-20T18:37:24.100435Z",
  "ended_at": "2024-08-20T18:37:24.100435Z",
  "expires_at": "2024-08-20T18:37:24.100435Z",
  "processing_status": "in_progress",
  "results_url": "https://api.anthropic.com/v1/messages/batches/msgbatch_013Zva2CMHLNnXjNJJKqJ2EF/results",
  "type": "message_batch"
}
```